**Q: I'm debugging which instruction files my agent picks up. Does the TypeScript Agent SDK tell a hook what was loaded and why?**

Use the `InstructionsLoaded` event. Its input, `InstructionsLoadedHookInput`, always includes `file_path`, `memory_type` and `load_reason`. The `memory_type` values are capitalized: `"User"`, `"Project"`, `"Local"` or `"Managed"`. The `load_reason` is one of `"session_start"`, `"nested_traversal"`, `"path_glob_match"`, `"include"` or `"compact"`. Three fields may be absent: `globs`, an array of strings, and the strings `trigger_file_path` and `parent_file_path`.

```typescript
type InstructionsLoadedHookInput = BaseHookInput & {
  hook_event_name: "InstructionsLoaded";
  file_path: string;
  memory_type: "User" | "Project" | "Local" | "Managed";
  load_reason:
    | "session_start"
    | "nested_traversal"
    | "path_glob_match"
    | "include"
    | "compact";
  globs?: string[];
  trigger_file_path?: string;
  parent_file_path?: string;
};
```